A theatre costume-rental assistant has a `reserve_costumes` tool that takes a list of garments with sizes and optional alteration notes. The developer has been pasting sample calls into the tool's description to convey how the nested list should look.

The Claude API has a dedicated place for these samples. Tool use examples go in the `input_examples` field of a tool definition and show Claude how to call the tool: when to include optional parameters, which formats to use and how to structure nested inputs.

```json
"input_examples": [
  {"garments": [{"item": "doublet", "size": "M", "notes": "shorten sleeves"}]},
  {"garments": [{"item": "cloak", "size": "L"}]}
]
```

The field works on user-defined tools like this one and on Anthropic-defined client tools. It does not work on server tools or on the computer use and browser use toolsets. Validate each example against `input_schema` before sending it.